Login works, tokens arrive and tool calls succeed, so Marcus believes the sign-in work on his startup's remote server is finished. His reviewer asks what attacks he has considered, and he has no list to check against.

His server implements Model Context Protocol (MCP) authorization over HTTP, and the MCP authorization specification (version 2026-07-28) supplies that list. Implementations MUST follow the normative security requirements in its Security Considerations, which cover:

- token audience binding and validation
- token theft
- communication security
- authorization code protection
- mix-up and confused deputy attacks
- open redirection
- Client ID Metadata Document security

These requirements are mandatory for implementations of the specification, so a working login does not establish conformance. Audience validation is one concrete example: an MCP server MUST validate that access tokens were issued specifically for it. Marcus reviews his implementation against all seven topics before launch.